Black oxide at five working days a lot costs a job a week that the shop's machines cannot win back. The example stands for outside processing lead time, described as easy to forget and often the real constraint on delivery. It appears in `date-and-load.md`, the reference file through which the `quote-build` skill of Anthropic's Claude for Manufacturing plugin checks a promised date against the shop.